**Q: I was told that any call to `feed_messages` makes me responsible for the Ruby tool runner's history. Is that always true?**

Only in some places. In the beta tool runner of Anthropic's Ruby SDK for the Claude API, taking over message history means the runner skips appending that turn's assistant message and tool results, leaving you to keep the conversation valid. Two actions trigger it when they happen inside an `each_message` or `each_streaming` block: calling `feed_messages`, and reassigning `runner.params[:messages]`.

A `feed_messages` call placed between `next_message` calls does not take over. The turn has been appended before `next_message` returns, so this pattern just adds a follow-up:

```ruby
message = runner.next_message
runner.feed_messages({role: "user", content: "Also check Boston."})
message = runner.next_message
```

Here `runner` comes from `client.beta.messages.tool_runner`.